**Is there a way to let Claude actually work inside my Google Slides presentations, or can it only give me text to paste in?**

Claude can work in the presentation itself through the Google Slides plugin in the Claude marketplace. The plugin connects Google Slides to Claude, and once connected Claude can read your presentations, edit them and add slides to them. That means you are not limited to copying suggested wording into a deck by hand: Claude reads what is already on the slides and makes the changes there. The plugin's marketplace listing sums up its purpose as "Read, edit, and add slides to your presentations."